Jonas is managing director of two GmbHs, a bike courier firm and a repair workshop. His business partner owns a third company, which Jonas has no access to. Before letting Claude into the books, Jonas wants to know whose data it would work with and what it would be allowed to do.

According to its listing in the Claude marketplace, Legistry handles formation, bookkeeping and taxes for corporations (Kapitalgesellschaften) in Germany. Its connector lets Claude work with the data of the user's GmbH or UG stored in Legistry, within two limits. Claude acts with the user's own permissions, and it works only for the companies that the user has access to.

For Jonas, that means Claude can work on the courier firm and the workshop with the rights Jonas holds in Legistry. The partner's company stays out of reach, because Jonas himself cannot access it.